**If an automatic resume fails on my Ruby message thread, does a retry carry on from where it broke?**

No. On a message thread (beta) in the Anthropic Ruby SDK, retrying after an automatic resume fails, or after you leave its stream, starts the call over. Output is billed again and tools can run again.

Part of the call's state survives. The thread keeps that call's container, plus its `system_` and `tools` if that call created the thread. Pass the call's other params again; otherwise the thread's own values are used.

One more step applies if the call started that container. Before you retry, use `thread.update` to set `container` to `nil`, or to just its `skills` if it has any.